A logistics company runs its shipment-tracing agents on self-hosted Claude Managed Agents. An upgrade went badly, and the operator is putting last week's database backup back in place. Midweek, though, the team had swapped the secret that the server uses for encryption, and the operator is unsure which value belongs in the configuration.

The server needs both values. When the encryption key has been rotated since the backup was taken, the old and the new key each go into the server's Secret or `.env` file, under two different settings:

- `CMA_STORE__CREDENTIALS_ENCRYPTION_KEY` holds the newest key.
- `CMA_STORE__CREDENTIALS_ENCRYPTION_KEYS_RETIRING` holds the key that the server had when the backup was taken.

For the logistics team, the midweek key goes in the first setting and last week's key in the second. The operator sets both before starting the server on the restored database.